# Code review: a draft managed sandbox policy for Claude Code

An administrator submitted this `managed-settings.json` to require Bash sandboxing, the Claude Code feature that limits what Claude's shell commands can write to and reach.

```json
{
  "sandbox": {
    "enabled": true,
    "allowUnsandboxedCommands": false,
    "enableWeakerNestedSandbox": false,
    "credentials": { "preset": "standard" }
  }
}
```

**Keep: the first two keys.** On Claude Code v2.1.285 or later, `enabled: true` combined with `allowUnsandboxedCommands: false` makes Claude Code ignore some sandbox-loosening entries in a repository's `.claude/settings.json` and `.claude/settings.local.json`. Pairing `enabled: true` with `sandbox.network.allowManagedDomainsOnly: true` has the same effect. The `--settings` flag can also supply `allowUnsandboxedCommands: false`, unless managed settings set it to `true`.

**Add: `autoAllowBashIfSandboxed`.** The draft leaves it unset. Claude Code still applies a repository's value for this key, as it does the repository's deny entries. Auto-allow approves most sandboxed Bash commands with no prompt, so set the key in the policy to control it.

**Add: seven more `false` values.** Only `enableWeakerNestedSandbox` is locked against developer changes. Each of these needs its own `false`: `filesystem.disabled`, `enableWeakerNetworkIsolation`, `allowAppleEvents`, `allowNestedUserNamespaces`, `allowNewRepositories`, `network.allowAllUnixSockets` and `network.allowLocalBinding`.

**Strengthen: `credentials`.** The value `"standard"` locks `credentials.preset`, and it requires Claude Code v2.1.341 or later. Two gaps remain. A developer can still open a location that is hidden by default, for example with a `filesystem.allowRead` entry. Some Claude Desktop sessions ignore the key, so list the locations to hide there as managed `deny` entries:

```json
"credentials": {
  "preset": "standard",
  "files": [{ "path": "~/.aws/credentials", "mode": "deny" }]
}
```